**Q: TDengine IDMP Plugin for Claude: one big skill, or several?**

Several. The TDengine IDMP Plugin in the Claude plugin marketplace includes these packaged skills:

- idmp-ai is the IDMP AI skill, covering AI availability, chat sessions and prompt-based creation of analyses or panels.
- idmp-analysis lists, searches, reads and resumes analyses, and prepares analysis create flows.
- idmp-annotation reads and writes element annotations.
- idmp-attribute works with attribute definitions, values, history and expressions.
- idmp-dashboard lists, reads, updates and templates dashboards.
- idmp-data deals with data import and export.

Each name starts with the idmp- prefix, followed by the area of IDMP that the skill handles.